A bootcamp instructor is drawing a diagram for his students of how Claude Code works. One student runs it inside a virtual machine and asks whether the arrow to the model should be erased, since everything is now sealed in the VM.

The arrow stays. Isolation in Claude Code, whether the sandboxed Bash tool, the sandbox runtime, a container, or a VM, limits which files a session can change and what it can reach on the network. It makes no difference to what goes to the model. The student's prompts and the files Claude reads are transmitted to the Anthropic API, or to whichever provider is configured, with a sandbox or without one. For what Claude Code sends and how to reduce it, the instructor can point the class to the Data usage page in the Claude Code docs.